Whether an exported `ANTHROPIC_API_KEY`, `ANTHROPIC_AUTH_TOKEN` or `ANTHROPIC_BASE_URL` overrides a chosen profile depends on how the profile was named to the Anthropic CLI (`ant`). Named through `ANTHROPIC_PROFILE`, the profile yields to all three variables. To have them disregarded, use `ant` 2.17.0 or later and name the profile with the `--profile <name>` flag. That approach does not help with `ant beta:worker`, a command that pays no attention to `--profile`.